# Test plan: verifying Models calls after the SDK upgrade in Python, PHP and Ruby

**Scope.** Three services list and retrieve Claude models with a beta header. In the SDKs for Claude API version `2026-10-21`, the non-beta Models methods no longer take `betas`. Each language needs a different check.

**Python: run the code path or a type checker.** A leftover `betas` on `client.models.list()` or `client.models.retrieve()` is a `TypeError`, and a type checker flags it too. Look also for uses of the `betas` key of `anthropic.types.ModelListParams`, which no longer exists. Passing code reads:

```python
page = client.beta.models.list(betas=[beta])
```

**PHP: test named and positional calls separately.** A named `betas:` on `$client->models->list()` or `$client->models->retrieve()` throws `Error: Unknown named parameter $betas`. Passing code reads:

```php
$page = $client->beta->models->list(betas: [$beta]);
```

Calls that pass arguments by position need a second review. In both non-beta methods, `workspaceID` and `requestOptions` have each moved up one place, so confirm that every value lands in the intended parameter.

**Ruby: assert on the outgoing header.** A test that only checks for the absence of exceptions proves nothing here. `client.models.list(betas: [beta])` doesn't raise, and neither does `client.models.retrieve` with `betas:`, yet the `anthropic-beta` header is no longer set. The test should confirm that the request carries that header. Passing code reads:

```ruby
page = client.beta.models.list(betas: [beta])
```

Update class assertions as well: the beta methods return `Anthropic::Beta::BetaModelInfo` where the non-beta ones return `Anthropic::ModelInfo`.